Three conditions stand between a caller and the Activity Feed entries that describe attestation changes on the Security posture page. First, Anthropic's Compliance API is enabled. Second, the caller's credential covers the organization in question. Third, that credential has a qualifying scope, where `read:org_audit` works and so does `read:compliance_activities`. The credential that has to meet the second and third conditions is a Compliance Access Key.